**What gets checked automatically when I contribute to the Claude Cookbooks repository? I'd like to know what CI will look at.**

The GitHub Actions workflows in anthropics/claude-cookbooks do five things automatically, as listed in the repository's contributing guide. They validate notebook structure, and they lint code with ruff, a Python linter and formatter with native Jupyter support. They test notebook execution, a step the guide marks as being for maintainers. They also check links. Finally, Claude reviews the code and the model usage. The guide adds that external contributors have limited API testing, in order to conserve resources.